**`details.kind()` on an idle event's stop details (Rust)**

`details.kind()` names the cause of an early stop in a Claude Managed Agents session (beta), a refusal being one example. The `details` value comes from `stop_details` on the `SessionStatusIdle` event. That field is optional and is filled when the session stopped early, so Rust code unwraps it with `if let Some`. It is distinct from `stop_reason`, which the loop uses to decide whether to exit.

```rust
// Event = BetaManagedAgentsStreamSessionEvents
Event::SessionStatusIdle(idle) => {
    if let Some(details) = &idle.stop_details {
        eprintln!("Stopped early: {}", details.kind());
    }
}
```